**I've got long reference docs that my Agent SDK agent needs only occasionally. Should everything go in CLAUDE.md?**

Skills suit this better. `CLAUDE.md` loads every session, while skills are markdown files that load on demand: the agent gets their descriptions at startup and reads the full content when it's relevant. In the Claude Agent SDK you configure them with `settingSources` plus the `skills` option. In Python:

```python
options = ClaudeAgentOptions(
    setting_sources=["user", "project"],
    skills="all",
    allowed_tools=["Read", "Grep", "Glob"],
)
```

`skills` accepts `"all"`, a list of skill names, or `[]` to disable all. Each skill must exist on disk as `.claude/skills/<name>/SKILL.md`, because the SDK has no programmatic API for registering skills. If you also pass a `tools` list, include `"Skill"`.